**My team lead is skeptical: surely handing the loop to the Claude SDK changes what the agent says? What do we actually gain?**

In Anthropic's Python calendar agent example on `claude-opus-5-6`, the answer stays the same. Both versions get one prompt: check Monday, March 30, 2026, then schedule a one-hour planning session that avoids conflicts. The hand-written multi-tool loop and the version built on `client.beta.messages.tool_runner()`, the beta SDK helper that runs the loop, produce identical expected output:

```text
I checked your calendar for Monday, March 30 and found an existing meeting from 2pm to 3pm. I've scheduled the planning session for 10am to 11am to avoid the conflict.
```

The gain is in the code. The tool runner program is roughly half as many lines and has no manual loop.